Add a plugin marketplace to Claude Code in one repository, switch to a different repository, and the marketplace is available there too. That happens because Claude Code tracks fetched marketplaces in a single per-user record. For each marketplace, the record stores its `source`, its `installLocation`, its `lastUpdated` value, and its `autoUpdate` value. You can find it at `~/.claude/plugins/known_marketplaces.json`.